**One update track for a whole company**

Priyanka administers developer tooling at a logistics firm. Her current method is a wiki note that asks engineers to pick the slower update track in Claude Code. Some follow it, others don't, and support tickets come from a mix of builds.

For enterprise deployments, Claude Code lets her replace the request with enforcement: managed settings can impose a consistent release channel across the organization. The release channel is the `autoUpdatesChannel` setting, either `"latest"` (the default) or `"stable"`, and it governs auto-updates and `claude update`. To standardize on stable, she sets it in managed settings:

```json
{
  "autoUpdatesChannel": "stable"
}
```

She should plan for two caveats. Native installations can drop to an older version on stable unless `minimumVersion` is pinned. Homebrew, apt, dnf and apk installations take their channel from the cask name or repository, not from this setting.